Minor versions of the Anthropic C# SDK (the `Anthropic` NuGet package) may contain backward-incompatible changes when those changes aren't expected to impact the vast majority of users in practice. The package generally follows SemVer (Semantic Versioning) conventions, and this is one of its stated departures from them. The test is expected practical impact, so a change of this kind can still affect the few applications that depend on the earlier behavior.